**I send big screenshots to claude-sonnet-5 and ask for pixel positions, but they don't line up with my file. What's going on?**

Check whether the screenshots exceed the model's image limits. For claude-sonnet-5 those are 2576 pixels per side and 4784 visual tokens, at one token per 28×28-pixel patch. The Claude API scales an oversized image down automatically, and the pixel coordinates Claude uses are positions in the image it saw, after that downscaling.

The fix is to resize the image yourself before uploading. The image you hold is then exactly the image Claude sees, and every coordinate maps 1:1. `resized_size()`, the reference function in Anthropic's vision coordinates guide, computes the target size. The Claude Cookbook's zoom tool applies it in Python with Pillow:

```python
from PIL import Image as PILImage

def prepare_image(image: PILImage.Image) -> PILImage.Image:
    target = resized_size(image.width, image.height)
    if (image.width, image.height) == target:
        return image
    return image.resize(target, PILImage.Resampling.LANCZOS)
```